Implementing a full Bi-Directional Contract Testing flow end-to-end is a task with its own agent in the Swagger Contract Testing plugin, a Claude marketplace plugin for PactFlow and Pact. As part of that flow, commonly shortened to BDCT, the agent generates consumer Pact tests with high coverage. This agentic BDCT driver, one of the plugin's six agents, is named bdct-tester.